A single gap can finish a grant or contract bid before drafting begins. The organization may be the wrong type of entity, hold an expired SAM.gov registration, lack an issued UEI, or have let its state charity registration lapse. It may lack the certification for an 8(a), HUBZone, WOSB, SDVOSB or small business set-aside, exceed the size threshold for the stated NAICS, fall outside the geographic limits, or be a current or recent grantee that the program excludes. Anthropic's Small Business plugin lists these hard stops under the eligibility check in the grant-rfp-writer skill's go/no-go reference.